**Worked example: one bug through Canopy's issue schemas**

Canopy is the issue-tracking app described by `prompts/canopy/BUILD_PLAN.md` in Anthropic's archived riv2025-long-horizon-coding-agent-demo repository. Its issue data is defined by Zod schemas in `shared/src/schemas/issue.ts`. This example follows one bug through them.

*Creating it.* `CreateIssueSchema` needs only three values: a UUID `projectId`, a `type` and a `summary` of 1 to 255 characters.

```json
{
  "projectId": "3f2b8c1e-5d4a-4b7e-9c21-8a6f0d1e2b34",
  "type": "Bug",
  "summary": "Board does not load"
}
```

With nothing else supplied, `priority` becomes 'Medium', and `labels` and `components` become empty arrays. The reporter could also have sent optional fields such as `assigneeId`, `epicId`, `parentId`, `sprintId`, `dueDate`, `storyPoints` (0.5 to 100) or `timeEstimate` (a non-negative integer). A `storyPoints` value of 0.25 would fail validation.

*The full record.* `IssueSchema` describes the complete issue. On top of the creation fields it has an `id`, a `reporterId` and a string `key` in a format like "CAN-123". Its `status` defaults to 'todo', `sortOrder` and `timeSpent` default to 0, and `resolvedAt` is optional.

*Changing it.* `UpdateIssueSchema` is the partial Create schema extended with optional `status`, `sortOrder`, `resolvedAt` and `timeSpent`. To apply one change to several issues, `BulkUpdateIssuesSchema` pairs `issueIds`, an array of at least one UUID, with an `update` object that `UpdateIssueSchema` validates:

```json
{
  "issueIds": ["7a1d4e90-2c3b-4f68-a5d7-91b0c2e3f456"],
  "update": { "status": "done" }
}
```

*Reporting a failure.* The plan's error shape is `ErrorResponseSchema` in `common.ts`:

```typescript
export const ErrorResponseSchema = z.object({
  error: z.object({
    code: z.string(),
    message: z.string(),
    details: z.record(z.unknown()).optional(),
  }),
});
```